After a resent create returns `409 plugin_name_taken`, you may fetch the plugin and still be unsure that it is yours, for example because other runs share your key. Claude Platform's Plugins API lets you go one step further and compare `release_notes` with what you uploaded. That value is found on one of the plugin's versions, and the one to read is the version identified by the plugin's `latest_version_id`.